A team running a code-review service wants one script that switches a customer to a new safeguards setup in a single unattended run: clear the old eligibility mark, set a new one, and reroute traffic.

On Claude Platform, moving a customer who was marked under only the zero data retention (ZDR) terms to Enterprise Frontier Safeguards (EFS) includes two waits that the script has to respect.

The first comes after the team finishes setting up its organization, including the EFS terms. The Anthropic account team must confirm that this customer can be marked for EFS. The team waits for that answer because the steps that follow end the customer's ZDR.

The second comes after the customer is marked again. The team checks the customer's status and waits until Anthropic approves the user profile. Only then do the customer's requests move to a workspace with EFS on.